Priya, a data analyst, needs a large quarterly report exported from her company's reporting system. The export is slow, so she starts it by hand in a browser and pastes the output into Claude Code afterward.

MCP tasks in Claude Code suit this kind of work. MCP, the Model Context Protocol, is the open source standard that connects Claude Code to outside tools through servers. An MCP task is a long job, like a report export or a build, that the MCP server runs itself through the MCP tasks extension. If the reporting system has an MCP server that supports tasks, Priya can connect it and ask Claude to run the export.

She needs Claude Code v2.1.304 or later. Further conditions on the session and the server also apply, and the server chooses on each call whether to start a task.